Where a request runs decides whether it should carry the fast mode setting for Claude Fable 5.2. In Claude Managed Agents, `speed: "fast"` comes out, as it does wherever fast mode isn't listed for the target model. On Claude Models on Google Cloud it stays, for Anthropic managed and for Google managed, where pricing is Google Cloud's. In Microsoft Foundry deployments hosted on Anthropic, `speed` is left out and fast mode comes from sending requests to a `claude-fable-5-2-fast` deployment.